# Hook events around a tool call in the Claude Agent SDK

Hooks in the Claude Agent SDK are callback functions that run application code when an agent event occurs. Six events concern tool calls, and each marks a different moment.

**The request.** `PreToolUse` fires when a tool call is requested. The callback can block the call or modify it, which makes this the event for stopping dangerous shell commands. It exists in both the Python and TypeScript SDKs.

**The permission decision.** `PermissionRequest`, also in both languages, fires when a tool call needs a permission decision, and it is the place for custom permission handling. `PermissionDenied` is TypeScript-only. It fires when auto mode denies a tool call, and that includes denials made without a classifier verdict. A callback can log the denial or tell the model that it may retry, with one exception: Claude Code ignores `retry: true` when the denial had no verdict.

**The outcome.** Success and failure are separate events, and both SDKs support them. `PostToolUse` fires when a tool call succeeds, so it suits writing file changes to an audit trail. `PostToolUseFailure` fires when tool execution fails, so it suits handling or logging tool errors. A log meant to cover both outcomes registers callbacks under both names.

**The batch.** `PostToolBatch`, available only in TypeScript, fires after a full batch of tool calls resolves. It runs once per batch, before the next model call. An application that wants to inject conventions a single time for the whole batch uses this event instead of repeating the text after each individual call.

Python applications therefore have four of these six events: `PreToolUse`, `PermissionRequest`, `PostToolUse` and `PostToolUseFailure`.